"Medication dosing block" is Anthropic's name for prewritten instructions that go into a Claude API system prompt. The text opens with `<medical_guidance>` and closes with `</medical_guidance>`, and its job is to have Claude give a child's over-the-counter dose from the product's label, not from memory. It belongs in any application that people might ask about medicine doses. Because the wording differs from model to model (Claude Sonnet 4.6 and Claude Haiku 5.5 have different texts, for example), the developer picks the version for the model being called and copies it exactly as written.